**Grouping and filtering by project tag use different syntax**

*I assumed the tag expression was identical for group-by and filter in the Usage and Cost Analytics API. Can I paste the same string into both?*

No, the forms differ. In the project tag beta (header `analytics-usage-cost-2026-08-24`), a group-by value begins with `tags.` and returns one row for each value of the tag:

```
group_by[]=tags.claude_project[cost_code]
```

A filter begins with `tags[` and keeps only usage that has the given value:

```
tags[claude_project][cost_code][]=CC-4410
```

Here `cost_code` is a sample tag key and `CC-4410` a sample value, so substitute your own. Don't replace `claude_project`: it's literal text, not a placeholder for a project name. If you send these URLs with cURL, add the `-g` option so that the brackets go out as written.